**New to this. I keep seeing strings like `agent.message` and `session.error` in Claude Managed Agents code. What does the dot mean?**

The dot separates a domain from an action. Session event types in Claude Managed Agents (beta) are named by the convention `{domain}.{action}`:

| Event type | Domain | Action |
| --- | --- | --- |
| `user.message` | `user` | `message` |
| `system.message` | `system` | `message` |
| `agent.message` | `agent` | `message` |
| `session.status_idle` | `session` | `status_idle` |
| `session.error` | `session` | `error` |

The same action can appear under several domains, so compare the whole string: `user.message` is something you send, while `agent.message` is something you receive. Webhook event types are a separate set, and some of their names differ from these.